# Design note: from four booking endpoints to two MCP tools

**Context.** A company has an internal API for booking meeting rooms, and it wants staff to book by asking Claude. The team is building an MCP server, a program that gives Claude tools to call, with the MCP Python SDK. The API in this example is fictional.

**Decision.** The server offers one tool for each task that staff ask for, and each tool calls every endpoint its task needs. The alternative was one tool per endpoint. That design would force Claude to make two tool calls for a single request such as "Find a room for six people at 10 a.m.", because the answer depends on both the room list and the day's bookings.

**Mapping.** Staff have two tasks, finding an available room and booking it.

| Endpoint | Purpose | Tool |
|---|---|---|
| `GET /rooms` | Lists rooms | `find_available_rooms` |
| `GET /bookings?day=` | Lists a day's bookings | `find_available_rooms` |
| `POST /bookings` | Adds a booking | `book_room` |
| `DELETE /bookings/{id}` | Cancels a booking | None |

Cancellation gets no tool, since neither task needs it.

**Connection to the API.** Both tools use one shared client from `httpx2`, an HTTP library that comes with the SDK:

```python
import httpx2

api = httpx2.AsyncClient(base_url="https://booking.example.com")
```

**Result shape.** `GET /rooms` also reports each room's floor and cost center, but the search tool drops those fields. Whatever a tool returns enters Claude's context, where unneeded fields only take up space. For six people at 10 a.m., the tool answers:

```json
{"available_rooms": [{"id": 3, "name": "Room 215", "seats": 12}]}
```